Deciding whether a thinking budget is well sized requires knowing how much thinking really took place. With extended thinking, the Claude API's deprecated `budget_tokens` mode, the requested budget does not answer that question, because a model like Claude Opus 4.5 treats it as a target and may use much less. The actual count is in the response, at `usage.output_tokens_details.thinking_tokens`, and can be compared with the budget that was sent.